A 400 error on a retry that follows a Claude refusal can mean that the credit token attached to it failed. The Messages API does not fall through to a full-price answer by default: it rejects the retry. This is the standard behavior of fallback credit (beta header `fallback-credit-2026-07-01`), the feature that reduces the cost of moving a refused request to another model, when the token is passed as a plain string in `fallback_credit_token`.